**I'm wiring the Compliance API into our log pipeline. Will Access Transparency include entries for the data in our own EFS bucket?**

On Claude Platform (the Claude API, set up in the Claude Console), it won't. Access Transparency has no record there for data in customer-owned storage, meaning Sealed Safety Data (encrypted prompts, responses, and model reasoning) kept in a bucket in your own cloud account. Enterprise Frontier Safeguards (EFS, in beta) requires that kind of storage.

Access Transparency gives you a record, through the Compliance API, of access to your data by Anthropic personnel. Its scope is limited to what Access Transparency covers, so confirm that coverage before you treat the feed as a complete history of access.